Users linking to or leaving a GitHub Enterprise (GHE) instance are tracked in the Compliance API activity feed at `GET /v1/compliance/activities`. These records do not always name the GHE configuration, because their `ghe_configuration_id` can be absent or null, unlike on an admin's `ghe_configuration_created` activity. A connection is logged with type `ghe_user_connected` (object `GheUserConnected`), and a disconnection is logged with type `ghe_user_disconnected` (object `GheUserDisconnected`).